**Can Claude Code Desktop test my app on a foldable iPhone simulator, folded and unfolded?**

*I'm adapting my iOS layouts for the iPhone Duo and want to see them in every state without leaving the conversation. Is that possible?*

Yes. The iOS Simulator pane in Claude Code Desktop, which streams a simulated device next to your conversation, can run your app on an iPhone Duo simulator. You can fold the simulated device into each of its three poses: closed, half open, and open. The pane is in public beta on macOS, and iPhone Duo testing has stricter requirements than the pane in general: Claude Desktop v4.29.0 or later and Xcode 27.1 or later with its iOS simulator runtime.